**Hi! A few of us want to try Ivo inside Claude next week, and I'm the one setting it up. What do we need to have ready, and how does the connection work?**

The Ivo plugin for Claude has account requirements and a connection step. On the account side, you need a paid Ivo account that has Intelligence access, and you need permission to the contract rooms that are relevant to your questions. For the connection, you use your Ivo workspace's MCP URL and authenticate with OAuth. Before the trial, check that the people involved have permission to the rooms holding the contracts they plan to ask about, and have the workspace's MCP URL at hand.